Cowork is Anthropic's way of working with Claude on real tasks in claude.ai chat. It uses your access, through your personal OAuth connectors, and only you see the work. Cowork is best for personal research and drafting. By comparison, Claude Tag runs in Slack channels on the team's service-account credentials for everyone in the channel to see, and Claude Code runs in your terminal or IDE with your local credentials and filesystem.